A developer of a desktop Model Context Protocol (MCP) client learns that an add-on she supports has become part of the main protocol. She is about to delete the code that announces support for it, yet many of her users connect to older servers.

SEP-3392 (Extension Lifecycle, Final, created 2026-09-25) says to keep it. Call R the core protocol revision that includes the feature. Revisions are negotiated per request, so her client cannot know in advance whether a server supports R. A client that still supports earlier revisions should keep advertising the extension identifier, so older servers can fall back to the extension's final revision.

For requests declaring R or later, the feature is core behavior and needs no negotiation, though it may differ from the extension. She stops advertising once her client supports no revision earlier than R. There is no separate sunset period.